For a minimal set of AWS KMS permissions, the IAM principal you sign in with for customer-managed encryption key (CMEK) setup on Claude Platform on AWS needs three actions on the key to attach it: `kms:Encrypt`, `kms:Decrypt`, and `kms:DescribeKey`. Selecting the key from a list is a convenience on top of that. Add `kms:ListKeys`, which works together with `kms:DescribeKey`, only if you want that option.